Estimating a sprint, the lead of a warehouse-robot troubleshooting assistant lists two tasks for a new client on Amazon Bedrock: keep retained Claude transcripts in the client's own storage, and receive reports of possible misuse. He sized both from Claude Platform's description of Enterprise Frontier Safeguards (EFS), the feature that covers them.

Both tasks work differently on Amazon Bedrock. Storage is set up through AWS, with the bucket and key saved on each project rather than on the account:

```bash
aws bedrock put-project-data-retention-storage \
  --project-identifier "$PROJECT_ID" \
  --model-provider anthropic \
  --storage-destination customer_managed \
  --storage-configuration "kmsKeyArn=arn:aws:kms:us-east-1:111122223333:key/1234abcd-12ab-34cd-56ef-1234567890ab,s3BucketArn=arn:aws:s3:::amzn-s3-demo-bucket,s3BucketOwner=111122223333" \
  --region us-east-1
```

The misuse reports are Safety Cases, and they arrive only as files. When automated review finds possible misuse, a Case file listing the flagged transcripts appears in the bucket under `review-cases/`. Whoever holds the bucket saves a response as `review-responses/CASE_ID.json` within 7 calendar days of the Case's arrival.